**Unarchive: keeping worktree changes in Claude Desktop**

**Unarchive** is how you keep uncommitted changes left in the worktree (isolated Git copy of the project) of an archived Claude Desktop Code tab session. Open the session from your archived sessions and select it. The worktree normally stays on disk with its changes, unless you discarded them with **Archive anyway** or they were only untracked files and a pull request Claude opened has merged. For a local session, Desktop removes worktree and changes about 30 days after archiving or your last opening of the session, whichever is later.